The `content` field of `CreateMessageResult`, the client's reply to an MCP `sampling/createMessage` request, accepts two shapes: one `SamplingMessageContentBlock`, or an array of such blocks. The field is inherited from `SamplingMessage`, the type describing a message issued to or received from an LLM API, and so are `role` and `_meta`. This is the definition in Model Context Protocol schema 2026-07-28, which deprecates `CreateMessageResult`.

```ts
content: SamplingMessageContentBlock | SamplingMessageContentBlock[];
```